**Changing `continuousAccessEvaluation` on a deployed connector**

A change to `continuousAccessEvaluation`, the field that sets Microsoft Graph token lifetime for the local Microsoft 365 connector in Claude Desktop on 3P, applies to tokens issued after the connector next starts, and users sign in again. Versions before Claude Desktop 4.29.0 behave differently. Users there don't sign in again, and a token that was already issued stays in use until it expires. To sign in again immediately on those versions, the user selects **Disconnect** and then **Connect**.